**VPC Service Controls and domain-restricted sharing as setup blockers**

VPC Service Controls can prevent Enterprise Frontier Safeguards (EFS) setup from completing on Google Cloud, and domain-restricted sharing can do the same. A platform offering EFS, currently in beta, on Claude Models on Google Cloud (Google managed) should speak with its Anthropic account team before beginning setup if it has one or both in place. The platform's Google Cloud account team is another place to get help.